Access Transparency adds a record and leaves permissions where they were. With the feature on, human views of an organization's covered content by Anthropic personnel are written to the Compliance API Activity Feed, but those personnel gain no new access and lose none. The purposes that permit access are set by the customer's agreement with Anthropic together with Anthropic's Usage Policies, and they read the same whether the feature is enabled or not.